**Modelling the Claude bash tool's input as a typed object. Are `command` and `restart` both mandatory?**

Neither is mandatory on every call. For the Claude API bash tool, `restart` is optional, and `command` is required except when `restart` is being used. Your type has to admit two shapes. One asks your application to run something:

```json
{"command": "ls -la *.py"}
```

The other asks it to restart the bash session and carries no command at all:

```json
{"restart": true}
```

A type that marks `command` as always present would fail on the second shape. Check for `restart: true` first, and otherwise expect a `command` string to execute in your session.